`Authorization`, on Claude Code's gateway model discovery request to `/v1/models`, carries `ANTHROPIC_AUTH_TOKEN` as a bearer token, or otherwise the `apiKeyHelper` value as a bearer token. Its companion `x-api-key` holds the API key that Claude Code resolved, such as `ANTHROPIC_API_KEY`. If a helper value is the only credential, it fills both headers. Company sign-in changes this: `Authorization` holds the sign-in's token instead, and `x-api-key` is omitted. Sending both headers requires v2.1.248 or later.